Duvo, a startup in the EMEA region, builds AI agents on Claude that run procurement, supply chain and category management processes for multi-billion-euro companies. In Anthropic's customer case study on the company, Duvo said it was doubling down on retail and CPG, short for consumer packaged goods. It named manufacturing and logistics as the industries it would move into next. The retail results reported in the case study came from Rohlik Group, an online grocer with more than €1.5 billion in revenue.